Before writing any application code, Owen wants to fetch one eligibility list file by hand from a terminal. His platform has Anthropic's approval for this, which the call requires, and he talks to the Claude API directly with an API key.

The Download Eligibility List endpoint handles it in a single curl command. Owen sets `ELIGIBILITY_LIST_ID` to the version's ID (`elst_...`) and `ANTHROPIC_API_KEY` to his key, then runs:

```bash
curl https://api.anthropic.com/v1/user_profiles/eligibility_lists/$ELIGIBILITY_LIST_ID/content \
    -H 'anthropic-version: 2026-10-21' \
    -H 'anthropic-beta: platform-efs-attestation-2026-11-05' \
    -H "Authorization: Bearer $ANTHROPIC_API_KEY"
```

The key travels as a bearer token in the `Authorization` header. The `anthropic-beta` line is mandatory because the endpoint is in beta. Afterward, Owen should compare the length and SHA-256 of his copy with the version's `file.size_bytes` and `file.sha256`, and repeat the download if either differs.